Reusable and independent views are the direction being pursued for a problem in MCP Apps, the Model Context Protocol (MCP) extension for interactive user interfaces. Max Stoiber (@mstoiber-oai), Ido Salomon (@idosal) and Liad Yosef (@liady) champion the effort. It is In Progress according to the MCP Apps Working Group charter, initial version 2026-05-21, which names the problem view sprawl across tools and servers.